A `claude_proj_file_...` ID in the Claude Compliance API identifies a project file only until the next save, because each save assigns a new ID. Requesting an ID from before the last save usually returns 404 `not_found_error` with the message `No file is found with the provided id.`, although the file is still there. Listing the project's attachments reveals the current ID:

```text
GET /v1/compliance/apps/projects/{project_id}/attachments
```